`rbac_groups` is the name that Claude Enterprise (claude.ai) groups take in Admin API URLs. Three write requests manage them:

```
POST   /v1/organizations/rbac_groups                   create
POST   /v1/organizations/rbac_groups/{rbac_group_id}   rename
DELETE /v1/organizations/rbac_groups/{rbac_group_id}   delete
```

Each needs an Enterprise Admin API key with `write:rbac_groups`. These endpoints are not available to Claude Console (Claude Platform) organizations.